A support operations manager, Kwame, runs several older chatbots and has been told to move them all to the newer kind of agent. He worries about converting them piece by piece and ending up with results that do not line up with one another.

His chatbots are Einstein Bots, and the Agentforce ADLC plugin in the Claude marketplace includes a skill for this move. The `agentforce-bot-upgrade` skill upgrades Einstein Bots into Agentforce agents end-to-end in a single pass. The steps it orchestrates include generating an Agent Spec for each bot, reconciling the planner across bots, and authoring with `agentforce-generate`, another skill in the same plugin that builds agents with Agentforce Agent Script.

For Kwame, the per-bot Agent Spec step treats each bot individually, while planner reconciliation is the step that works across all of them.